**The idleCompaction setting in Claude Code**

`idleCompaction` is a Claude Code setting kept in settings.json. Giving it the value `false` switches off idle compaction, the terminal feature that summarizes a conversation of 200K tokens or more after about 54 minutes idle, just ahead of the one-hour prompt cache expiry. The entry is written like this:

```
"idleCompaction": false
```

The setting needs Claude Code 2.1.290 or later.